**Three PHP constructor calls that behave differently in v1**

Upgrading the Anthropic PHP SDK to v1 for Claude API version `2026-10-21` calls for a look at three patterns. A token passed on a machine that exports `ANTHROPIC_API_KEY` now travels without that key. An empty string is regarded as a passed credential, leaving the requests with none; use `null` to pass nothing. Two credentials at once produce `\InvalidArgumentException`.

```php
new Client(authToken: $token);               // token only
new Client(apiKey: '');                      // no credential sent
new Client(apiKey: $key, authToken: $token); // throws
```

`Anthropic\Client` accepts at most one of `apiKey`, `authToken`, and `credentials`.